**Review notes: Kubernetes resources for a self-hosted Claude Managed Agents server**

*Change under review:* A team runs Claude Managed Agents on its own Kubernetes cluster. Its agents use dynamic workflows, the beta feature in which an agent writes a script that starts many agents and the server executes it as a background workflow run. The team's document-review runs regularly keep well over a hundred agents busy at once. The author's description reads: "No resize needed. The server is already planned for 128 turns, and workflow agents just take some of those."

*Comment 1: the capacity assumption is wrong.* With `scheduler.max_concurrent_turns` at its default, which this deployment keeps, one server runs up to 128 workflow agents simultaneously. Those agents come in addition to the server's 128 other turns. A plan built around 128 turns in total leaves out the workflow load.

*Comment 2: this workload meets the condition for resizing.* Runs that frequently approach 128 concurrent workflow agents call for 4 vCPUs and 8 GiB of memory on each server. The team doesn't use the Files API, so 8 GiB is the right figure. If it adopts the Files API later, memory should grow by 1 GiB.

*Comment 3: where the change goes.* Edit the server values file. The two keys are `requests.cpu` and `limits.memory`, and both sit under `server.resources`. Set the first to match 4 vCPUs and the second to match 8 GiB.

*Verdict:* Changes requested. Correct the description and add both resource values.